No replies at all come from an e-scooter company's rider-support bot after the developer changes its model to Claude Opus 5. He rewords the system prompt twice, and every call still fails with a 400 error.

The prompt may be fine. A leftover model-specific setting in the request code can break a request outright, and `budget_tokens` returns a 400 on Claude Opus 5.

Claude Code's `/claude-api prompt-audit` command reads request code along with prompts, so it reports this kind of problem. In Anthropic's support-desk example it produced 10 findings and ranked this one first:

```text
1. budget_tokens returns a 400 on Opus 5 (support_agent.py:10). This code
   does not run against its own target model. Everything else here is
   quality; this one is an outage.
```

The developer should run the audit, review the proposed diff, and deal with `budget_tokens` before the quality findings.